Understanding and preserving an authentic brand voice was the deciding quality when one brand management company compared several AI models. The company was brand.ai, and the model it chose was Claude. In Anthropic's case study, which does not state the Claude version involved, brand.ai co-founder Michael Carter called Claude's communication thoughtful and nuanced from the first tests and said its responses had a "distinctly human quality" that separated it from other models.